**Q: What fields does a `session_history` entry have in the claude-for-legal study plan?**

The sample in the study-plan skill of the claude-for-legal law-student plugin shows six fields per entry in `study-plan.yaml`: `date`, `subject`, `type`, `n_questions`, `score` and `weak_subtopics`. The `type` names the kind of session, such as `bar-prep-mbe`, and `weak_subtopics` is a list rather than a single value.

```yaml
session_history:
  - date: 2026-05-08
    subject: Evidence
    type: bar-prep-mbe
    n_questions: 10
    score: 6
    weak_subtopics: [hearsay-exceptions, character-evidence]
```

This sample entry describes an Evidence session on 2026-05-08 with 10 questions and a score of 6, with hearsay exceptions and character evidence marked as weak spots. `session_history` is the log that the skill reads when it adapts the plan.